**Why does a Terraform provider need Anthropic's command-line tool?** *I expected the `terraform` binary to be the only thing to install.*

The Anthropic Terraform provider (beta) lists two tools as requirements: Terraform 1.11 or later, and the `ant` CLI. The CLI handles sign-in at a terminal, and two of its commands matter during setup:

```bash
ant auth login
ant auth status
```

`ant auth login` signs you in and stores the login in a profile, meaning a named configuration file, and the provider uses that profile. The output of `ant auth status` includes your organization ID, the value for the provider's `organization_id` argument. One caveat applies: an exported `ANTHROPIC_API_KEY` or `ANTHROPIC_AUTH_TOKEN` overrides the login, so `unset` it first.